# Questions from a gateway developer about MCP Events signatures

These answers describe webhook delivery in the Model Context Protocol (MCP) Events extension, SEP-3415 (created 2026-10-05, status Final).

**What does the `v1,` signature cover?**
It is the base64 of `HMAC-SHA256(secret, webhook-id + "." + webhook-timestamp + "." + body)`. The key is the base64-decoded part of the secret after `whsec_`, the portion before `body` is UTF-8, and `body` MUST be the raw bytes received, never JSON that was parsed and serialized again.

**Is `webhook-id` the event's `eventId`?**
No, and it MUST NOT be derived from it, since `eventId` comes from upstream, may be unsafe in a header, and repeats across matching subscriptions. The server generates a high-entropy `webhook-id` of ASCII letters, digits, `_` and `-` for each message and reuses it on retries. Control envelopes take the form `msg_<type>_<random>`.

**Why is there sometimes a `v1a,` entry?**
A server MAY add an ed25519 signature to deliveries and verification POSTs. It identifies the sending server, supports an allowlist of known servers, and holds up if an HMAC secret leaks. Endpoints not enforcing server identity ignore it.

**Where is the public key?**
The Server Card publishes it in `signingKeys` under `remotes[].extensionsInfo["io.modelcontextprotocol/events"].webhooks`, a location that depends on ext-server-card#55. It is a JWK set (`kty: "OKP"`, `crv: "Ed25519"`) whose keys carry a `kid`, with old and new keys listed together during rotation. The OAuth `jwks_uri` of RFC 8414 is separate and serves the authorization server's token-signing keys.

**Can the key come from the request?**
It cannot, because the attacker controls challenge and delivery bodies. The key MUST come from an origin the client already authenticates. Fetch the card from the MCP connection's own origin, and refuse cards hosted elsewhere or reached through cross-origin redirects.